**Questions and answers: the Files API from Rust**

*Do I have to opt in to a beta before working with files?*
No. In the Anthropic Rust SDK, the Claude API's Files API is reached through `client.files()`, and the calls go out without a beta header.

*I uploaded a photo rather than a PDF. Does the message look the same?*
The constructor name is the same, but the block type differs. An uploaded image is referenced with `ImageBlockParam::from_file_id`. A document such as a PDF is referenced with `DocumentBlockParam::from_file_id`. Pick the type that matches what you uploaded.

*Where does the ID for those constructors come from?*
It comes from the upload. `client.files().upload(...)` returns a value, and if you bind it to `file`, its `id` field is what you pass. For a document that goes into a list of content blocks, the full expression is `DocumentBlockParam::from_file_id(&file.id).into()`, where `.into()` performs the conversion the list needs.

*What else can `client.files()` do?*
Apart from `upload` and `download`, it has three methods: `list`, `retrieve_metadata` and `delete`.

*Claude produced a file. How do I get it onto my disk?*
Chain a download and a save, each with its own `.await?`:

```rust
client.files().download(file_id).await?.save_to(path).await?;
```

*Can I reuse the file's name as the path?*
Avoid that. The save overwrites an existing file at `path`, so your program should decide the destination itself instead of taking the name that came with the file.